**Admin-only reads for sensors and the virtual controller in Zoom Rooms**

Reading a Zoom Room's sensor data or fetching the virtual controller URL maps to a granular OAuth scope that appears only at the `admin` level. Many other Zoom Rooms endpoints, such as List Zoom Rooms, come with a `:master` scope as well, but these two show none.

```text
zoom_rooms:read:sensor_data:admin
zoom_rooms:read:virtual_controller:admin
```

The first belongs to Get Zoom Room sensor data and the second to Get Zoom Rooms virtual controller URL, as listed in the OAuth scopes reference of the Zoom plugin in Anthropic's knowledge-work-plugins repository.